Anthropic's single-agent-loop-kit moves a folded subagent's hard limits, such as policy checks, approval rules and "never do X unless Y" lines, out of the prompt and into a tool, where they are enforced. The rule does not have to vanish from the text the agent reads, though. The skill that replaces the subagent can still explain the rule, so that the agent is able to explain an outcome to the user.